Two event planners and a freelance florist, who is a Slack guest, share a direct message and ask Claude to organize a delivery timeline. Claude posts a notice about guests and gives no answer. The planners' administrator, Ingrid, checks what governs this in their workspace, which is outside Enterprise Grid.

When a Slack guest is in a group DM in such a workspace, Claude Tag follows the **How should Claude work in channels with guests** value on the workspace's page or on the **Slack** page:

| Value | Result in the group DM |
| :- | :- |
| **Restrict** (default) | Claude posts its guest notice instead of an answer |
| **Channel only** | Claude runs with channel-only access |
| **Full access** | Claude answers |

The notice matches the default, **Restrict**. Ingrid can change the value, but not for this one chat, because group DMs in a workspace are controlled together.